The wire format of Claude Managed Agents webhooks puts three headers on every delivery: `webhook-id`, `webhook-timestamp` and `webhook-signature`. All deliveries are HMAC-signed. A single `X-Webhook-Signature` header is not the format, so verification code built around it does not match what Anthropic sends. Forward the headers untouched to the beta SDK method, shown here in Python with Flask:

```python
event = client.beta.webhooks.unwrap(
    request.get_data(as_text=True),
    headers=dict(request.headers),
)
```